The founder of a meal-kit subscription business does not want a five-page document when he asks for one number, and he does not want one number when investors need a thorough review.

The `/analyze` skill in Anthropic's Data Analyst plugin addresses this by telling Claude to sort each data question into one of three complexity levels:

- **Quick answer**: a single metric, simple filter or factual lookup, such as "How many users signed up last week?"
- **Full analysis**: multi-dimensional exploration, trend analysis or comparison, such as "What's driving the drop in conversion rate?"
- **Formal report**: a comprehensive investigation with methodology, caveats and recommendations, such as "Prepare a quarterly business review of our subscription metrics"

The sorting happens in the first step of the workflow, and each level has its own presentation format later on. His one-number question gets the answer stated directly, while the investor review opens with an executive summary.